Upgrading the SDK is the first remedy when creating, retrieving, listing or updating a profile fails on Anthropic's Google Cloud platform, since older clients can't make these calls. The alternative is to call the organization-level base URL. Neither route is documented to add deletion, which isn't among the operations listed for Claude Models on Google Cloud (Anthropic managed). These rules belong to the user profiles feature.